A finance analyst asks a developer to fill in a cost spreadsheet for a payroll-entry bot that operates a desktop program through Claude Opus 4.6. The developer needs the fixed token overhead that the desktop-control tool adds.

Claude Opus 4.6 supports the computer use tool only through `computer_20251124`, one of two earlier beta versions; the other is `computer_20250124`. Both versions share these figures:

- System prompt overhead: 466–499 tokens added to the system prompt.
- Tool definition: about 735 input tokens for each tool definition, a number measured with `computer_20250124`.

These values don't apply to the `computer_toolset_20260801` toolset, which adds about 4,500 input tokens with its default members. If the bot later migrates to the toolset, that row of the spreadsheet needs replacing. Screenshots and other tool results consume further tokens on top of the fixed overhead.